"Why does this request need a date stamped on it?" The question comes from a developer whose crossword-generator agent is about to run code in a hosted container for the first time. None of her earlier Claude API work involved such a value.

The dated string is a beta header. On the Claude API, a beta header gives access to experimental features and new model capabilities before they join the standard API. Cloud environments in Claude Managed Agents are such a feature: they are in beta on every model, and their header is `managed-agents-2026-04-01`.

The Python SDK calls for these resources sit under `client.beta`. Given an existing `agent` and `environment`, a session starts like this:

```python
session = client.beta.sessions.create(
    agent=agent.id,
    environment_id=environment.id,
)
```